**Longest pause the Claude computer toolset can ask for in one call?**

300 seconds. The tool that pauses is called `wait`, a member of the computer toolset in the Claude API's beta Messages reference. Its input type, `BetaComputerWaitInput`, has one field: `duration`, a number measured in seconds, with a maximum of 300. That ceiling works out to five minutes for a single call. A ten-second pause has this input:

```json
{ "duration": 10 }
```

Because the unit is seconds, a value such as 5000 written with milliseconds in mind would be far above the allowed maximum.